**Exercise with solution: the cost of a two-request task on Claude Opus 5.5**

*Problem.* An agent finishes a task in two Claude API requests to `claude-opus-5-5`. The token counts are illustrative.

| Request | Uncached input | 5-minute writes | 1-hour writes | Cache reads | Output |
| --- | --- | --- | --- | --- | --- |
| 1 | 200 | 40,000 | 0 | 0 | 1,000 |
| 2 | 300 | 2,000 | 0 | 40,000 | 800 |

List prices per million tokens are $4.00 for input, $20.00 for output, and $0.20 for cache reads. The read price is 0.05x input on this model; other models use a different multiplier. Cache writes bill at 1.25x input (5-minute) or 2x input (1-hour). What did the task cost?

*Solution.* Price all five counts separately, then add the requests. In Python, given each `response.usage`:

```python
INPUT, CACHE_READ, OUTPUT = 4.00, 0.20, 20.00  # Claude Opus 5.5

def request_cost(usage):
    cc = usage.cache_creation
    writes_1h = cc.ephemeral_1h_input_tokens if cc else 0
    writes_5m = cc.ephemeral_5m_input_tokens if cc else 0
    return (
        usage.input_tokens * INPUT
        + writes_1h * INPUT * 2.0
        + writes_5m * INPUT * 1.25
        + (usage.cache_read_input_tokens or 0) * CACHE_READ
        + usage.output_tokens * OUTPUT
    ) / 1_000_000

def task_cost(responses):
    return sum(request_cost(r.usage) for r in responses)
```

Request 1 gives (800 + 200,000 + 20,000) / 1,000,000 = $0.2208. Request 2 gives (1,200 + 10,000 + 8,000 + 16,000) / 1,000,000 = $0.0352. The task cost $0.2560. For aggregates, the Usage and Cost Analytics API is available.

*Follow-up.* Request 2 looks healthy, since cache reads should make up most input tokens in an agent loop. Had `cache_read_input_tokens` been small beside `input_tokens` plus `cache_creation_input_tokens`, you would confirm that caching is engaged and that the prompt prefix is unchanged between requests.